**Memory as structured note-taking**

Memory, also called structured note-taking, is a technique in which an agent regularly writes notes that persist outside the context window and pulls them back in later. The Claude API supports it through the memory tool. The notes let the agent track progress on complex tasks and hold on to critical context that would otherwise be lost over dozens of tool calls or across context resets. Following a reset, meaning a new session or a compaction, the agent reads its own notes and continues.